After a Claude Code conversation has been compacted into a summary, Claude receives the skill list once more. That behavior arrived in version 2.1.304 on October 19, 2026. The same release adjusted the command for reloading skills: unchanged skills are left out, and only new or changed ones are sent to Claude. That command is `/reload-skills`.